A publishing group and its audiobook subsidiary each have their own Claude organization, yet their staff share one Slack workspace. Administrators on both sides plan to hook that workspace up to their own account this week.

Only one of them can. In Claude Tag, a workspace pairing is the link that lets `@Claude` run in Slack, and a Slack workspace or Enterprise Grid pairs with one Claude organization at a time. The other direction is open: a single Claude organization can connect multiple Slack workspaces. The two teams should therefore agree on which organization holds the pairing before anyone connects. Changing it later means that an Owner in the organization holding the pairing has to disconnect it first, and until that happens Claude Tag refuses the new pairing.